A chatbot that wants to identify its user might send a link containing a token, or display a code to enter on a web page. Both can be forwarded to someone else, so a page that recognizes a chatbot's or app's user this way must not begin a Sign in with Claude flow. The chatbot itself is no place to start one either, because the callback can't get back to the originating device. A paste box for the callback URL or its code is also forbidden. These limits of the beta service cover both on-device routes: directly opening the authorization URL and opening your login page.